**How do I fetch one of my Managed Agents agents when I'm running on Amazon Bedrock?**

Send a `GET` request to `/anthropic/v1/agents/{agent_id}`. This is the Get Agent (Amazon Bedrock) endpoint in the Claude API beta, and it retrieves a single Managed Agents agent on Amazon Bedrock. Replace `{agent_id}` with the identifier of the agent you want.

```
GET /anthropic/v1/agents/{agent_id}
```

Note the `/anthropic` prefix at the start of the path. Each call returns one agent, described as a `BetaManagedAgentsBedrockAgent` object. In the documented example, the request goes to the host `https://bedrock.$AWS_REGION.amazonaws.com` with the header `anthropic-beta: managed-agents-2026-04-01`.